**Triggering a slash command from Python code**

To invoke a project's custom slash command programmatically in the Claude Agent SDK, send the shorthand exactly as a user would type it, with any arguments after it. The project's command files must also be loaded: an explicit `setting_sources` list that lacks `"project"` leaves the templates in `.claude/commands/` unloaded. The pieces involved are `ClaudeAgentOptions`, `ClaudeSDKClient` and its `query` method.

```python
from claude_agent_sdk import ClaudeAgentOptions, ClaudeSDKClient

options = ClaudeAgentOptions(
    model="claude-opus-5-5",
    cwd="chief_of_staff_agent",
    setting_sources=["project"],
)
async with ClaudeSDKClient(options=options) as agent:
    await agent.query("/slash-command-test this is a test")
    async for msg in agent.receive_response():
        print(msg)
```